Tasks in Claude's voice mode, available on Pro, Max, Ultra and Team plans, follow four steps. First, start voice mode in a chat. Next, say what you need, for example: "I'm meeting a customer tomorrow. Find my notes from our last few calls and make me some slides." Then keep talking while Claude works; it tells you about the results during the conversation. Finally, open the finished work in that same chat. Tasks count toward your usage limits, so you may hit them sooner than in a regular voice conversation.